After setting his annual Claude Pro plan to cancel and letting the year run out, a physics tutor named Emeka is ready to subscribe again on the web. His old plan was billed in a currency that differed from what his neighbors see when they sign up, and he wants to know what he will pay in this time.

When someone re-purchases a Claude Pro, Max, or Ultra plan after canceling the previous one and waiting for the end of its term, the new plan follows the offer for new subscribers in that region. If they are offered a single currency, Emeka pays in that currency. If they are offered several currency options, he has those same options. The rule is the same whether he returns to Pro or chooses Max or Ultra.